The model-update skill belongs to the Earnings Reviewer plugin in the Claude marketplace, and it updates financial models with new data. The plugin's listing names four kinds of input: quarterly earnings, management guidance, macro changes and revised assumptions. Given such data, model-update adjusts estimates, recalculates valuation and flags material changes.